Topaz video upscale (`topaz-video-upscale`) is "purely a resolution upscale," in the words of the QuickDesign skill in the claude-plugins-community repository. The skill lists this among the model's gotchas: it does not help with motion blur or shake. Any motion artifacts that exist in the footage before upscaling stay in the output, so a shaky or blurred clip remains shaky or blurred at the higher resolution.